**Q: I've done the caching and prompt trimming. If I have to give something up for more speed on the Claude API, what should I try before dropping to a smaller model?**

Try fast mode, which you set through the `speed` field on a request. It runs the same model with faster output at a higher price, so what you give up is dollars, not capability. That is why it comes first among the latency tradeoffs, a group that also includes effort, model choice and turning thinking off. Check current availability and pricing in the fast mode documentation, count the added cost against your spending limit, and measure the gain on your own workload.